`/ship`, Claude Code's command for opening a pull request, looks at each changed file's name before it commits. For a file such as `.env` or `password.txt`, it prints `By its name, this file may hold secrets` or `By their names, these files may hold secrets`. If the file holds no secret, commit your work yourself on a branch other than the default branch. Otherwise, set the file aside, for example from your shell, and then run `/ship` again with the same arguments:

```bash
git stash push -u -- <file>
```